The repository for a fishing-forecast app is frozen until Friday's release, but the team lead wants an estimate today of how much work a move to Claude Haiku 5.5 involves. A developer has started searching files by hand for old settings.

Claude can do the survey without touching the code. This prompt lists what would break and tells Claude to make no edits:

```text
/claude-api list what breaks moving to claude-haiku-5-5. Don’t edit code.
```

Once the freeze lifts, a second prompt has Claude migrate the existing project:

```text
/claude-api migrate this project to claude-haiku-5-5
```

Both begin with `/claude-api` and name the target by its model ID, `claude-haiku-5-5`. The first suits the frozen repository because it only reports. The second carries out the migration, so the team should save it for after the release.